A security reviewer at a bank is testing whether a personal plugin could slip a lookalike tool past Claude Code by avoiding the usual MCP naming. Her organization delivers a server called `corp`.

Claude Code's sec-default mod checks for this at `tool.list`, the event that sets the tools the model sees. A tool added by a `user`-tier hook (from a plugin a person installed) is dropped if it has no `mcp__` in its name but reads as one of the organization's tools with its words joined, for example `McpCorpExport`. It is also dropped if its name differs only in case, or in how its words are joined, from a name the organization's tiers list.

A name that does carry `mcp__` is never read that way. So `mcp__corp_tools__x` is not taken for a tool of `corp` by that comparison.